**Can we switch off the Compliance API if we only read Safety Cases as files?**

*We never call the Safety Cases API, so I figured the Compliance API was unnecessary for Enterprise Frontier Safeguards.*

Leave it on. On platforms that have the Safety Cases API, the Compliance API should stay enabled even for a files-only setup in the Enterprise Frontier Safeguards beta. Turning it off has effects that include these two:

* **Missing Safety Cases.** While it's off, a workspace gets no Safety Cases if it lacks a Case bucket, the bucket in your cloud account where Anthropic writes readable Safety Cases and Transcripts.
* **Missing Transcripts.** On Claude Platform, any request sent while it's off has no Transcript, either in your Case bucket or through the Safety Cases API.

The second effect hits file users directly.